**Q: `gh` and `terraform` can't verify certificates through my custom proxy in the Claude Code sandbox. I believe there's a setting for this, but only for Macs. Correct?**

Correct. Claude Code 2.1.69 added `sandbox.enableWeakerNetworkIsolation`, and the setting is macOS only. It allows Go programs such as `gh`, `gcloud` and `terraform` to verify TLS certificates when you use a custom MITM (man-in-the-middle) proxy with `httpProxyPort`. The setting targets that particular combination: a Mac, a custom MITM proxy used with `httpProxyPort`, and Go programs that need to verify TLS certificates.